**The parsed message object from the Anthropic SDK gives me the content, but I need the HTTP headers too, `anthropic-organization-id` in particular. Do I have to bypass the SDK?**

No. Every Anthropic SDK except Ruby has a raw-response accessor for reading Claude API response headers such as `anthropic-organization-id` and `anthropic-workspace-id`. Use `with_raw_response` in Python, `.withResponse()` in TypeScript, and `.with_response()` in Rust. Java has `.withRawResponse()`, C# has `WithRawResponse`, Go has `option.WithResponseInto()`, and PHP has `->raw`. In the Ruby SDK, you read response headers through middleware instead.